**Keeping the unified Claude experience off past February 1, 2027**

An organization with customer-managed encryption keys (CMEK) starts with the unified Claude experience (chat and Claude Cowork in one conversation) switched off, and an Owner or Primary Owner can enable it. The default flips to on as of February 1, 2027, except for organizations that also use zero data retention (ZDR) or a HIPAA-ready configuration, to which the date doesn't apply. To stop the default change, an Owner or Primary Owner opens **Organization settings > Capabilities** ahead of that date and selects **Keep disabled**.